**`Could not update your spend limit` with a reason**

In Claude Code, this error means the server rejected a spend limit change you made:

```text
Could not update your spend limit: <reason from the server>
```

Read the reason and choose a limit that satisfies it, such as a lower amount. When the change keeps failing, make it from your claude.ai billing settings in the browser instead.